**My understanding is that the Checkly MCP server is only meant for reading past results. Right?**

That's too narrow. The Checkly MCP listing in the Claude marketplace recommends the server whenever an agent needs live Checkly account context, check status, check results, test sessions, root cause analyses, result assets, status pages, incidents or account environment variables. It also names one action as a use case: triggering existing checks. So Checkly's official MCP server is meant for current account information as well as earlier results. Its tool list also includes tools that make changes, namely `create-account-environment-variable`, `create-status-page-incident` and `invite-account-member`.